How does the sandboxes Helm chart of self-hosted Claude Managed Agents know which pods are your servers? You describe them: they live in the `cma-server` namespace, carry the label `anthropic.com/role: server`, and serve port 8400. That description opens the network path to them, and it belongs in `cma-values.yaml` as `egress.cmaServer`. Written on one line inside the `egress` block, it reads:

```yaml
cmaServer: {pods: {namespace: cma-server, matchLabels: {anthropic.com/role: server}}, port: 8400}
```